`thinking_mismatch_allowed` is an entry type in `input_transformations`, available on the Claude API with the `thinking-binding-controls-2026-08-01` beta header. Each entry names a thinking block that failed the prefix check yet reached the model unchanged, because the API didn't enforce the check on that request. Log these entries to find edits to `system`, `tools`, or earlier messages before you enforce the check with `prefix_mismatch_behavior`.